In the Migration to AWS plugin from the Claude plugin marketplace, Design is the third of five phases for moving from Google Cloud Platform (GCP) to Amazon Web Services (AWS). During Design, the plugin maps each GCP service to its AWS equivalent. The listing on claude.com gives two examples: Cloud Run maps to Fargate, and Cloud SQL maps to RDS.